A Python loop can feed questions to `claude-opus-5-6` without ever choosing between a create and a continue request. The setup line below only records the Messages request fields and contacts no server. The first pass through the loop creates the server-side conversation, and each later pass continues it.

```python
import anthropic

client = anthropic.Anthropic()
thread = client.beta.messages.thread(
    model="claude-opus-5-6", max_tokens=1024, system="You are a baking coach."
)

for question in ["What flour suits bread?", "How long should it rise?"]:
    message = thread.send({"role": "user", "content": question})
    for block in message.content:
        if block.type == "text":
            print(block.text)
```

Every `send` returns a message whose text blocks hold the answer. This is the SDK helper for message threads, a Claude Messages API beta.